**When a copied project can't see its files**

Files missing from a project that Claude Desktop on third-party (3P) copied automatically before version 5.11492.0 are still in the original folder. Attach it through **Add** beside **Folder**, choosing **Choose a folder** if offered and then **Choose a different folder**. The **Folder** dialog now lists two folders, possibly with the same name; expand them and remove the one marked **Empty folder** using its **x**. Begin a new task to work with your files, because sessions copied with the project remain on the empty folder.